**Code review: an unlink script and its retry plan**

The change under review unlinks a Linked billing customer (Claude Platform OAuth, beta) through the Claude API, using cURL:

```bash
curl https://api.anthropic.com/v1/user_profiles/uprof_01HV9Z/unlink \
  -H "authorization: Bearer $ANTHROPIC_AUTH_TOKEN" \
  -H "anthropic-version: 2026-10-21" \
  -H "anthropic-beta: user-profiles-search-2026-08-30" \
  -H "content-type: application/json" \
  -d '{"oauth_app_id": "clid_01ABcDeFgHiJkLmNoPqRsTuV"}'
```

The author's plan: on a `503`, put the same call in a queue that reruns weekly until it returns `200`.

**The request is correct.** The path holds the customer's user profile ID, and `oauth_app_id` holds the app's client ID. `ANTHROPIC_AUTH_TOKEN` must contain the access token of the app's operator service account. The beta header is required for this endpoint.

**Know its reach.** A connection ties the customer's Claude organization to the profile, and this call ends all of our app's connections on that profile. To end just one, we would send a revocation request to `auth.claude.com` with `connection_id` and the app's client authentication.

**The weekly retry needs to change.** A `503` can leave the unlink partly done. Repeating it with backoff is effective within a day of the first request. Later than that, the repeat can come back `200` with an empty `revoked_connection_ids` while revoking nothing of what remains from the connections that the failed request ended. They can retain OAuth tokens or billing access, and the queue would record a success.

**Even a prompt retry has a cost.** If the customer made a new connection after the failure, repeating the unlink ends that one as well.

**Requested change.** After a `503`, send one revocation request per `connection_id` stored before the failed call. That has no time limit and spares newer connections.